**Q: I disabled one tool and stubbed another between eval rounds on my Claude app. Neither is the thing I'm tuning. Can I still compare to the baseline?**

No, take a new baseline. Eval hill-climbing records an environment fingerprint alongside the baseline, made up of the repo commit, the lockfile hash, local patches or stubs, disabled tools and the model id. Your two changes touch the stub and disabled-tool entries directly. The fingerprint is re-verified before each round's run, and a changed fingerprint means re-baselining, because the comparison is broken either way, whether the score then goes up or down.